Midway through moving a public library's catalogue to a new database, the migration assistant stops responding. Claude had requested a database command, that command asked for a password, and nobody was there to type one.

The assistant implements the Claude API's bash tool (`bash_20250124`) with a persistent session: one long-lived bash process owned by the application, which prints a unique sentinel line after each command to mark where the output ends. A command that never completes, such as one waiting for input, never lets its sentinel appear, so the session is blocked forever.

Every command therefore needs a deadline. When the deadline passes, the application does three things:

1. It stops the shell and everything the command started.
2. It restarts the session.
3. It returns the timeout message, such as `Error: command did not finish within 30 seconds`, as a `tool_result` with `is_error` set to `true`.